**A cleanup filter that removes "blank" blocks**

A filter that discards content blocks without text looks harmless, but on a Claude model with preserved thinking, such as `claude-fable-5-1`, it can strip thinking blocks that must be returned. Serializers and stream parsers can do comparable damage. Each response's `content` array has to be sent back entire and in order, apart from a turn holding a `fallback` block, which has a separate rule. The seemingly blank thinking block does carry the reasoning, encrypted, in a field named `signature`.